**Q: I missed the London event. What sort of thing did the workshops teach, and which customers got a mention?**

The workshops at Code w/ Claude London 2026 ranged from going beyond the basics with Claude Code to optimizing thinking budgets and effort levels across Anthropic's models. Anthropic said it demonstrated how it and customers like Spotify, Base44 and Legora were already recapturing the experience of going directly from an idea to a running program. That experience was the theme of the keynote by Boris Cherny, Head of Claude Code, who recalled the excitement of early tinkering and suggested that compilers, typecheckers and build systems had put distance between having an idea and seeing it run.